**Q: I'm setting up OAuth for Zoom Video Management. A lot of Zoom's scopes come with a `:master` version, so I assume these do too?**

They don't. The granular OAuth scopes reference in the oauth skill of the partner-built Zoom plugin (in Anthropic's `anthropics/knowledge-work-plugins` repository) lists no `:master` variant for any Zoom Video Management endpoint. Each one appears in exactly two forms: a plain scope and the same scope with an `:admin` suffix, such as `video_mgmt:read:channel` and `video_mgmt:read:channel:admin`.

All of these scopes start with the `video_mgmt:` prefix, and the reference sorts the endpoints into five groups: Channels, Permissions, Playlists, Videos and files. Your assumption does hold for some other products in the same file, for example `user:read:user:master` under Zoom User, but not for Video Management.